**Q: What's the point of the gotchas file that ships with the growth-pulse skill in Anthropic's small-business plugin?**

It lists failure modes that produce confidently wrong growth advice. The file is `small-business/skills/growth-pulse/reference/gotchas.md` in the GitHub repository anthropics/knowledge-work-plugins. Its entries each name a mistake, explain why it matters, and contrast a bad version with a good one. Topics include recommending more spend on a saturating channel, reporting CRM deal value as revenue, inventing attribution, and burying the funnel drop-off.

The file states its reason at the top: "Owners move real budget off this pulse, so a plausible-sounding mistake here costs money." The pulse is the growth readout the skill gives the business owner, and the owner acts on it with actual spending decisions.